Availability causes account for several of the 404 `not_found_error` responses from the Compliance API's Security posture endpoint (`GET /v1/compliance/organizations/{organization_id}/security_posture`). The organization might not be on Claude Enterprise, or Security posture might not be available to it, as with a Claude Console organization. Its Security posture page might have been turned off. Security posture might be available while the endpoint does not serve that organization. Finally, availability itself might not have been checkable, and then a later request can succeed.